No email has arrived since the developer of a houseboat-rental site asked Anthropic to review his connector, and its row in the Claude Console says **Test link only**. He is tempted to submit again.

He shouldn't yet. Anthropic doesn't email the result of a review for sign-up from your connector, the Signing in with Claude beta feature that offers **Continue with Claude** in a dialog box. The status appears in the **Sign-up with Claude** column of the connector's row as **Test link only**, **In review**, **Live** or **Not approved**. **Test link only** means that the dialog box appears only on the test page. An approved connector also carries that label until Anthropic turns on the dialog box, and it should not be submitted again. Anthropic support can tell him whether his connector was approved.